**A listed folder is refused because the entry is a link**

Users of Claude Desktop SSH remote sessions may be unable to start a session in a folder that appears to be allowed. One cause is that only a symbolic link permits the folder and Claude Desktop has dropped that link, as it does for a link inside another listed folder. When the link points to a folder where users should work, put the real folder in `allowedWorkspaceFolders`. Never do so for a home, a folder containing a home, or a hidden folder in a home and its subfolders.